Finding and retrieving a provider's primary research from within Claude is the job of four tools in one marketplace plugin. A pair of them name a shared custom library: `bwg_search_shared_custom_library` and `fetch_shared_custom_library`. The other pair are `bwg_search_documents` and `fetch`. Together these form the search and retrieval group of the BWG Global Research plugin, which investors can add to Claude from the Claude Marketplace on claude.com.